**Message threads are append-only: compacting with your own summary**

A message thread (Claude API beta, header `message-threads-2026-08-12`) is append-only, which means a summary can't take the place of its earlier turns. Compacting the conversation therefore means starting a new thread from the summary. One approach is to write the summary in your code and send it as an ordinary message in a new create request, together with `system` and `tools`. No extra beta header is needed, and it works on every model and platform that supports threads.

```json
"thread": {"type": "create"}
```